**24 graded rows on each side of the returns fold**

Twenty-four graded rows and twenty-four traces were recorded for each variant in the 2026-10-08 run on the Tamberwick Home support desk. The starting system's set lives in `results/baseline/`, and the set taken after the returns fold lives in `results/v1/`, where a single-line `change.md` notes what was altered. Anyone wanting the actual code edit that produced v1 will find it in `fold-returns.diff`. All three paths are under `examples/support-desk/example-run/` in `anthropics/single-agent-loop-kit`.